**Q: Isn't a system card just a pile of safety test results? What I want to know is what Anthropic decided about deploying Claude Sonnet 5, so I figured I'd skip it.**

Don't skip it, because it holds what you're after. The Claude Sonnet 5 system card has two subjects: the safety evaluations of the model, and the deployment decisions made for it. You were right about the first and missed the second. Both are in one document, at https://www.anthropic.com/claude-sonnet-5-system-card, so a reader interested in deployment decisions for Claude Sonnet 5 opens the same link as someone interested in its evaluations.